A freelance developer was handing over a wedding-speech drafting site in May 2026 and would be unreachable through the summer. The client asked whether it would keep running untouched. The site's only model call went to `claude-sonnet-4-20250514` on the Claude API.

The site needed one change before handover. That ID belongs to Claude Sonnet 4, whose deprecation, the notice that a model is heading for retirement, was announced on April 14, 2026. Its retirement on the Claude API was scheduled for June 15, 2026, which fell inside the developer's absence.

Anthropic recommended migrating from Claude Sonnet 4 to Claude Sonnet 4.6. The developer's job was to point the drafting call at Claude Sonnet 4.6, check a few sample speeches and deploy before leaving. The Model deprecations page carried further details.